**My project has a `verify` skill, and so does the CLI repo I add with `--add-dir ../cli`. How do I run the CLI repo's version?**

Use its prefixed name, in the form `/<prefix>:<skill-name>`, at the Claude Code prompt:

```text
/verify       runs your project's skill
/cli:verify   runs the skill from ../cli
```

Claude Code gives an added directory's skill a prefix when its folder name clashes with an enterprise, personal, or project skill, or with a skill in a directory you added earlier. The existing skill keeps the plain name. The `/` menu lists the added directory's skill under its prefixed name, so you can look it up there. The prefixed name requires Claude Code v2.1.309 or later.